Zapier is the second build path in the build-connector skill of Anthropic's Small Business plugin. The skill uses it when the Claude connector directory has nothing and the tool is one of Zapier's 8,000+ apps, and it describes the mechanics in `use-zapier.md`. It rates Zapier good for needs of the form "when a work order is created, do X," since Zapier handles the trigger and the plumbing. It rates Zapier poor for bulk historical pulls or anything high-volume, because billing is per task.